# Design note: one session payload for several platforms

**Context.** Our service creates Claude Managed Agents (beta) sessions with `POST /v1/sessions`. That endpoint is available at `https://api.anthropic.com`, on Claude Platform on AWS and on Google Cloud (Anthropic managed), and we want to target any of them.

**Decision.** Build the payload and common headers in one shared function, and keep the URL and authentication in a small adapter per platform. The example Create Session requests support this split, since their bodies and common headers match across all three while their URLs and credentials do not.

**Shared headers.** Both cloud examples send `Content-Type: application/json`, `anthropic-version: 2026-10-21` and `anthropic-beta: managed-agents-2026-04-01`, as does the example for the Anthropic host.

**Shared payload.** The AWS and Google Cloud examples use four fields:

```json
{
  "agent": "agent_011CZkYpogX7uDKUyvBTophP",
  "environment_id": "env_011CZkZ9X2dpNyB7HsEFoRfW",
  "initial_events": [
    {
      "type": "user.message",
      "content": [{"type": "text", "text": "Where is my order #1234?"}]
    }
  ],
  "title": "Order #1234 inquiry"
}
```

`agent` takes the agent's ID string, `environment_id` selects the environment that defines the container configuration, and `title` holds text such as "Order #1234 inquiry". We place the user's opening question in `initial_events` as a `user.message` event, so it is included at creation time.

**Adapters.**

- *Anthropic host:* `Authorization: Bearer $ANTHROPIC_API_KEY`.
- *Claude Platform on AWS:* SigV4 request signing against `https://aws-external-anthropic.$AWS_REGION.api.aws/v1/sessions`.
- *Google Cloud (Anthropic managed):* a bearer token from `gcloud auth application-default print-access-token`, sent to a `claude.googleapis.com` URL that ends in `/invoke/v1/sessions`.